`thinking_delta` events still appear in a Claude Messages API stream when the thinking display setting, which controls the text of thinking deltas, is `"omitted"` or the beta value `"updates"`. A thinking block that holds reasoning streams at least one such delta with an empty `thinking` string, followed by its signature. Empty deltas can also open a thinking block that does have text.